Five kinds of request set off the same skill in Anthropic's Marketing plugin (repository anthropics/knowledge-work-plugins): a search engine optimization (SEO) audit, keyword research, content gap analysis, a technical SEO check and a competitor SEO comparison. A user can also invoke it directly by slash command, supplying a URL or topic followed by an audit type, as its argument hint shows:

```yaml
argument-hint: "<url or topic> [audit type]"
```

That command is `/seo-audit`.